Single repositories and organization-wide wildcards, on github.com or on a GitHub Enterprise host, can all receive write access in a Claude Tag Bundle. On github.com the entries are `owner/repo` and `owner/*`, where `owner` is a GitHub organization. Elsewhere they are `host/owner/repo` and `host/owner/*`, and `github.com` is never a valid `host`. All four go in `repositories`, written `Repositories` in C# and Go, through the beta Claude Tag API (Claude Enterprise organizations only).